Immutability is a rule of the Claude Files API, and it covers three properties of an uploaded file. The content cannot be modified, the name cannot be changed, and the expiration is set once at upload and stays fixed. To update content, upload the new version as a new file and delete the old one, which in the Python SDK looks like this:

```python
client.files.delete(file_id)
```